**Q: Where on claude.ai do I download my data so I can load it into Claude Desktop on 3P? I looked through settings and found nothing.**

Go to **Settings > Privacy > Export data** on claude.ai and click **Export**. That produces the export you can choose in the import wizard of Claude Desktop on third-party (3P).

If **Export data** isn't there, ask a workspace owner to enable member data export, which is off by default on Team and Enterprise workspaces. The owner turns on **Allow members to export their own data** under **Organization settings > Data and privacy** on claude.ai. It can't be turned on in a HIPAA-ready organization. Personal claude.ai accounts can always export.